The Patrick J. McGovern Foundation is one of only a few private foundations with an in-house team of engineers and data scientists, according to its Claude Enterprise case study. It ran into the problems of financial due diligence, the review of nonprofit finances ahead of a grant, in its own grant making. The foundation decided to build a solution for the whole philanthropic sector and chose Claude for it, and the result was Grant Guardian.